Priya runs IT for a logistics company on Claude Enterprise. She wants to move Claude Code from one company-wide set of settings to per-team settings and fix which team's settings take priority. Her plan was two separate scripts, and she worried about the gap between them, when only half the change would be in place.

The Claude API endpoint Update Claude Code Managed Settings Configuration covers this. `POST /v1/organizations/claude_code/managed_settings/configuration` changes the organization's Claude Code managed settings mode, the RBAC Group order (the precedence among groups that have settings), or both, in one atomic write. Priya sends `mode`, `rbac_group_order` and `rbac_group_order_version` in the same body.

The Claude Code Managed Settings API is in beta and limited to Claude Enterprise organizations. Her request needs the header `anthropic-beta: ce-claude-code-managed-settings-2026-10-06` and an organization-level Admin API key with the `write:claude_code_managed_settings` scope.